**A 95% success rate on cache-refresh pings seems plenty to me. Does the odd timeout really show up on the bill?**

It can. A keep-alive request, the small request sent during a pause to refresh the 5-minute prompt cache, does its job only if it completes. If it times out, the cache can expire and the next turn writes it again.

In one of Anthropic's Claude Sonnet 5.5 triage sessions (September 24, 2026, a 6-minute pause before every turn), 2 of 39 keep-alive requests timed out, and the cache expired before those two turns. The session wrote 214,000 tokens to the cache, where the other two runs wrote 80,000 to 85,000. It cost 38% more than the same run's session on the 1-hour setting.